**Interrupting Claude or adding an image in an Agent SDK session**

A chat interface built on the Claude Agent SDK may need to stop Claude partway through a response, or let the user include an image with a message. Both needs are met by sending messages to a running agent. If the interface also renders partial message events, an interruption cuts the stream, and a tool call whose block is still open when `message_stop` arrives should be treated as having incomplete input. `message_stop` is delivered on a cut stream from Claude Code v2.1.290, bundled in the TypeScript SDK from v0.3.290 and the Python SDK from v0.2.164.